**Why Connect role is disabled when adding an AWS role to Claude Tag**

An admin who has entered a role ARN and hosts in Claude Tag may find **Connect role** still disabled. The button waits for confirmation that the IAM trust policy limits the token subject (`sub`) to your organization. First check that the policy either lists full subjects that begin with your **Subject prefix**, or matches the prefix with a trailing wildcard:

```json
"StringLike": {
  "identity.anthropic.com/agents:sub": "wimse://identity.anthropic.com/org/org_01Hx7rQkPzT9sN3mVbJw2eYd/agent/*"
}
```

The organization ID shown is an example. Only if one of those holds should you select **The role's trust policy requires the subject prefix shown above**.